# How to restore access after a refresh fails

A cloud account that is already linked in the Claude Platform Verification Portal can be refreshed. If the refresh returns “Couldn’t verify access”, the fix is to grant the access a second time.

## What the message means

There are three possible explanations:

- The access was removed.
- The access was set up in a form that the portal no longer accepts.
- The access was never set up.

The same procedure covers all three, and the account keeps its link while you work.

## Steps

1. Go to the **Linked accounts** page and click **Link account**.
2. Enter the account that failed the refresh. For a Google Cloud project, type the project ID. The page lists a number for the project, and that number is the wrong value for this field.
3. Run the setup that the portal displays.
4. Click **I’ve granted access**.
5. Click **Verify**.

## If “Account limit reached” interrupts you

The message can appear when you click **Next**. It means that your organization already has as many linked accounts as it can have on the cloud that you selected. When you are adding a new account, the remedy is to ask your account team or Anthropic support to let you link more.

During this procedure you are not adding anything new. Contact Anthropic support and tell them that the account is already linked.